Contract quotes, party names, registered agent data and CLM exports come from counterparties, and Anthropic's corporate-legal plugin regards that text as attacker-controlled. If such a value begins with `=`, `+`, `-`, `@`, a tab or a newline, a spreadsheet will read it as a formula or the row structure will break. For this reason the tabular-review skill's Excel Output Spec makes formula injection defense a step before any cell is written to Excel, Sheets or CSV.